Teams still on a 4.x model can power an agent with `claude-haiku-4-5-20251001`, `claude-sonnet-4-6`, `claude-opus-4-5-20251101`, `claude-opus-4-6`, `claude-opus-4-7` or `claude-opus-4-8`. Other options are `claude-haiku-5-5`; Sonnet as `claude-sonnet-5`, `claude-sonnet-5-5` or `claude-sonnet-5-6`; Opus as `claude-opus-5`, `claude-opus-5-5` or `claude-opus-5-6`; Fable as `claude-fable-5`, `claude-fable-5-1` or `claude-fable-5-2`; and Mythos as `claude-mythos-preview`, `claude-mythos-5`, `claude-mythos-5-1` or `claude-mythos-5-2`. Together these 20 IDs make up the supported models of the Claude Managed Agents beta.